**JSON outputs in a stream: keys, values, and words**

JSON outputs, requested from the Claude API with `output_config.format`, stream one key and value at a time. A long string value is treated more finely: once its first 200 bytes are past, the rest usually arrives word by word. The size of the streamed pieces might change, and the word-by-word pattern is the usual case, so some values can still arrive all at once.